**`--append-system-prompt`**

`--append-system-prompt` is a flag passed when starting Claude Code. It adds to Claude's instructions by appending to the system prompt, and it removes nothing from that prompt. Choose it over an output style when the goal is an addition supplied at launch. A custom output style differs in that, under the full system prompt, it omits Claude Code's built-in software engineering instructions unless its `keep-coding-instructions` field is `true`.